Gift Finder by Supraise is a plugin listed in the Claude marketplace, at claude.com/marketplace/plugins/gift-finder-by-supraise. Its listing describes it as a way to find the right gift for anyone. The user supplies two things, a description of the person who will receive the gift and a budget, and gets back real products from major retailers.